An architecture practice connects several MCP servers to Claude Desktop on 3P, the third-party deployment. Only one of them, a rendering service, needs a long time per call. The administrator would rather not change the limit for all the others.

For a single server, the setting is `toolTimeoutSec`, placed on that server's entry. The general key, `mcpToolTimeoutSec` (integer, 60–3,600 seconds, since version 1.37937.0), sets the per-call timeout for MCP tool calls broadly, so it can stay as it is.

The general key also affects the Claude tab's shell tool. That tool runs up to 600 seconds, or the `mcpToolTimeoutSec` value if that is lower. With `mcpToolTimeoutSec` at 300, the shell tool stops at 300 seconds. With it at 1,200, the shell tool still stops at 600 seconds, because the higher value does not extend it.